A newly promoted engineering manager has taken over a team and asks a simple question: who is actually in this team's access group right now? He would like to get the answer from a request he can run again whenever the team changes.

The List RBAC Group Members endpoint, one of the Claude API's beta organization endpoints, answers it. It lists the members of an RBAC Group, and it is called with the GET method:

```
GET /v1/organizations/rbac_groups/{rbac_group_id}/members
```

He replaces `{rbac_group_id}` with the ID of the group he wants to inspect. The method matters here, because the same path called with POST is a different operation in the Claude API, Add RBAC Group Member, which adds a User to the group. To see who belongs, he sends GET.